`reportUsage()` is an async method on the client-side JavaScript `UsageTracker` class in the partner-built Zoom plugin's "Minutes Calculation for Billing" guide. It is meant to send Video SDK usage to your own backend periodically. The method calls `calculateUsage()`, which totals the session's participant-minutes, and POSTs the result as JSON to `/api/usage`.

```javascript
// Send to your backend periodically
async reportUsage() {
  const usage = this.calculateUsage();
  await fetch('/api/usage', {
    method: 'POST',
    headers: { 'Content-Type': 'application/json' },
    body: JSON.stringify(usage)
  });
}
```